After granting a colleague a higher spending cap, a developer named Duc Lim wants his admin dashboard to show who asked, when, and the outcome, without a second lookup. The response of the Claude API's Approve Spend Limit Increase Request endpoint carries all of it. The call returns an object whose `type` is `spend_limit_increase_request`, with `id`, `actor` (who submitted the request), `created_at`, `period`, `resolution`, `resolved_at`, `resolved_by`, `spend_limit`, `spend_summary` and `status`.

For a status badge, Duc maps `status`, which takes one of three values: `"approved"`, `"denied"` or `"pending"`. The requester's column comes from `actor` and the date column from `created_at`. His code should allow null in `resolution`, `resolved_at`, `resolved_by`, `spend_limit` and `spend_summary`.